How the main Claude app and Anthropic's proactive agent app work together will be shaped by what Anthropic learns from users, the company said when it introduced the agent. The two are separate, because the agent has an app of its own. That app is Claude Duet, where Claude brings up what needs attention and keeps working when the user steps away.